**Faster answers about a document: resource or tool call?**

Suppose a user asks Claude what a particular report says. One design has the information reached through tool calls. A faster and more efficient design delivers the report's content inside the prompt from the start, leaving no tool call to make for that text. In the Model Context Protocol (MCP), the feature that enables the second design is the resource: data exposed by an MCP server that the application fetches and includes in the prompt sent to Claude.